Setting Templates, a tag in the Zoom Phone API, contains four operations: listing templates, adding a template, getting one template's details and updating one template. The last two identify the template by `templateId`. In the endpoint inventory of the partner-built Zoom plugin (anthropics/knowledge-work-plugins), no delete operation appears under this tag.

```
GET   /phone/setting_templates                listSettingTemplates
POST  /phone/setting_templates                addSettingTemplate
GET   /phone/setting_templates/{templateId}   getSettingTemplate
PATCH /phone/setting_templates/{templateId}   updateSettingTemplate
```